Tomás builds scheduling software for a community theater in C#. He'd like Claude to draft a rehearsal reminder, and he has the `Anthropic` package installed, yet he can't tell how to express the question as C# objects.

With the Anthropic C# SDK, a Claude Messages API request is a `MessageCreateParams` object passed to `client.Messages.Create` and awaited:

```csharp
using Anthropic;
using Anthropic.Models.Messages;

var client = new AnthropicClient();

var message = await client.Messages.Create(new MessageCreateParams
{
    Model = Model.ClaudeOpus5_6,
    MaxTokens = 1000,
    Messages =
    [
        new UserMessageParam
        {
            Content = "Draft a reminder for Thursday's dress rehearsal.",
        },
    ],
});
```

Three properties are filled in. `Model` takes the constant `Model.ClaudeOpus5_6`, where the Python and TypeScript versions pass the string `claude-opus-5-6`. `MaxTokens` is 1000. `Messages` contains one `UserMessageParam`, whose `Content` is the question. Claude's reply is then found in the blocks of `message.Content`.